**Q: My understanding is that Claude only takes images as base64, so my Python script downloads each hosted image and encodes it first. Is that step required?**

It isn't. The Claude Messages API also accepts an image block whose `source` has `"type": "url"` and a `url` field holding the image's address. With that form, your code does not read the file or base64-encode it. A request through the Anthropic Python SDK looks like this:

```python
import anthropic

client = anthropic.Anthropic()
response = client.messages.create(
    model="claude-opus-5-6",
    max_tokens=16000,
    messages=[{
        "role": "user",
        "content": [
            {"type": "image", "source": {"type": "url", "url": "https://example.com/image.png"}},
            {"type": "text", "text": "Describe this image"}
        ]
    }]
)
```

Base64 remains the fit for files that you hold locally.